# Questions and Answers on Starting a Zoom Video SDK Web Project

The answers here follow the Framework Integrations guide in the Zoom plugin, found at `partner-built/zoom-plugin` in anthropics/knowledge-work-plugins.

**Which official Zoom sample matches my framework?**
Plain JavaScript or TypeScript projects have videosdk-web-sample on `master`. React has videosdk-react on `main`, and Vue or Nuxt has videosdk-vue-nuxt-quickstart on `main`. Next.js developers use videosdk-nextjs-quickstart, choosing `app-router` for the App Router or `pages-router` for the Pages Router.

**Are there samples for the UI Toolkit or for authentication?**
Yes. The guide lists videosdk-zoom-ui-toolkit-react-sample for the UI Toolkit with React and videosdk-auth-endpoint-sample for the Auth Endpoint. Each is on `main`.

**How does a Nuxt 3 app load the SDK?**
It uses a client-only plugin, `plugins/videosdk.client.ts`, which imports `ZoomVideo` from `@zoom/videosdk` and calls `defineNuxtPlugin` to return `provide: { zoomVideo: ZoomVideo }`. A page then retrieves it and can call `$zoomVideo.createClient()`.

```vue
<script setup>
const { $zoomVideo } = useNuxtApp();
</script>
```

**What key does Zoom For Government (ZFG) need?**
According to the guide, ZFG use requires a separate SDK key, obtained from marketplace.zoomgov.com.

**Is there a package version for ZFG?**
Yes, and it is the first of the guide's two ZFG options. The dependency is `"@zoom/videosdk": "1.11.0-zfg"`, and the client is initialized with `client.init('en-US', 'Global');`.

**What is the second ZFG option?**
It is a custom web endpoint, passed at initialization along with a zoomgov.com library URL.

```javascript
client.init('en-US', 'https://source.zoomgov.com/videosdk/1.11.0/lib', {
  webEndpoint: 'www.zoomgov.com',
});
```